# Tool reference: how `/analyze-bond-rv` prices a bond and builds its curves

`/analyze-bond-rv` is the bond relative value command of the LSEG Financial Analytics Plugin, which is partner-built and lives in the anthropics/financial-services GitHub repository. It relies on LSEG tools for bond pricing, yield curves, credit curves and scenario analysis. Knowledge of spread frameworks and of rich/cheap assessment (judging whether a bond is expensive or inexpensive) comes from a companion skill named `bond-relative-value`, to which the command refers. Three of the tools provide the data behind the spread analysis.

## `bond_price`

The command tells Claude to pass this tool the bond identifier(s) and to take six items from the response:

- clean/dirty price
- yield
- duration
- convexity
- DV01
- currency

A benchmark bond is priced too, if the user provided one.

## `interest_rate_curve`

This tool supplies the risk-free yield curve and is used in two stages: list, then calculate. The curve requested is the one for the bond's currency, which is among the items extracted during pricing. Interpolating the curve at the bond's maturity is how the command computes the G-spread, the bond's spread over the risk-free curve.

## `credit_curve`

The credit spread curve also takes two stages, though the first one differs. Claude is instructed to search by country/issuerType and then calculate.

| Tool | First stage | Second stage | Result |
|---|---|---|---|
| `interest_rate_curve` | List | Calculate | Risk-free yield curve |
| `credit_curve` | Search by country/issuerType | Calculate | Credit spread curve |